Does an organization that sends protected health information (PHI) to the Claude API need two arrangements from Anthropic? It needs only one. The privacy and security protections that HIPAA requires, together with access to supported API features, come from enabling HIPAA readiness. Adding zero data retention (ZDR) on top is unnecessary, because HIPAA-ready API access exists as an alternative to ZDR for organizations in this position.